**Order of authority in the Zoom plugin's Unreal Meeting SDK reference**

The file `references/unreal.md`, in the Meeting SDK skill of the Zoom plugin for Claude (Anthropic's `knowledge-work-plugins` repository), gives a two-step order for consulting documentation on the Unreal wrapper of the Zoom Meeting SDK. Step one reads: "Treat wrapper docs as wrapper behavior source of truth first." Step two is to cross-check base semantics against the native Meeting SDK reference. The second step carries a condition: it applies where the wrapper notes indicate parity with the native SDK.